An allowlist, a list of the executables that are permitted to run, is one of several protections for the Claude API's bash tool (`bash_20250124`), whose commands are untrusted model output. A blocklist is not sufficient in its place. Alongside the allowlist, the application rejects the shell operators `&&`, `|`, `;`, `` ` `` and `$()`. It also runs commands in an isolated environment (a container, a VM or a restricted user), sets timeouts and resource limits, and logs every command.